# How to start a dream with curl

In the Claude API, a dream is an asynchronous job that uses the transcripts of past sessions to produce a reorganized version of a memory store. These steps create one through `POST /v1/dreams`, part of the Dreams API, which is in research preview.

1. **Set the headers.** The endpoint is in beta, so `anthropic-beta` must contain `dreaming-2026-04-21`. The `anthropic-version` and `anthropic-workspace-id` headers are optional.
2. **Fill in `inputs`.** It holds exactly one `memory_store` entry and exactly one `sessions` entry.
3. **Choose `model`.** Give a model ID string, or an object with `id` (1 to 256 characters) and an optional `speed`. The schema lists `"fast"`, but dreams accept only `"standard"`, which is also the default.
4. **Add `instructions` if you want them.** This optional text, 1 to 4,096 characters, steers how the dream reads the sessions and organizes the output memory store.

Replace `MODEL_ID` with a model that dreams support, and replace the example IDs with your own.

```bash
curl https://api.anthropic.com/v1/dreams \
    -H 'Content-Type: application/json' \
    -H 'anthropic-version: 2026-10-21' \
    -H 'anthropic-beta: dreaming-2026-04-21' \
    -H "Authorization: Bearer $ANTHROPIC_API_KEY" \
    -d '{
          "inputs": [
            {"type": "memory_store", "memory_store_id": "memstore_..."},
            {"type": "sessions", "session_ids": ["sesn_..."]}
          ],
          "model": "MODEL_ID",
          "instructions": "Group notes by project and merge repeated entries."
        }'
```

What comes back is the dream object, which you poll for the result. Although this request sends `model` as a plain string, the response gives it as an object, as it always does. The dream uses that one model for all of its work.